**Q: What's the dependency check in the computer-use-best-practices onboarding, and what happens when it fails?**

The `first-run` skill, the guided onboarding for this demo in Anthropic's claude-quickstarts repository, has Claude confirm that a virtual environment is active and that dependencies are installed by running:

```bash
python -c "import computer_use, playwright; print('ok')"
```

The command imports the demo's `computer_use` package together with `playwright`, and prints `ok` when both imports work. If the import fails, the skill tells Claude to point the user to the Installation section of `README.md` and stop there, rather than carry on to the browser task or the trajectory viewer.